Deciding how to customize HTTP in the Anthropic TypeScript SDK comes down to one question: do you need a different function, or only different options? The SDK's default is to require a globally defined `fetch`. When another implementation is wanted, either polyfill the global or give it to the constructor as `new Anthropic({ fetch })`.

```typescript
import fetch from "my-fetch";

globalThis.fetch = fetch;
```

When the existing function is fine and only `RequestInit` values should change, leave it in place and put those values in `fetchOptions`.